To give a Team or Enterprise organization in Claude.ai a systematic workflow for choosing high-impact research problems, an Organization Owner uploads a single zip file. With the skills and code execution switches both on, the owner goes to the organization's skills and plugins and uses the add button at the top to upload it. The file is the scientific-problem-selection ZIP, downloaded beforehand, which holds the Scientific Problem Selection skill.